**Building a form that attaches a GitHub repo to a Claude Managed Agents session. Which inputs must I mark as mandatory, and can I read the token back later to prefill it?**

A `github_repository` resource has three required fields. `type` is the fixed string `"github_repository"`, `url` is the GitHub repository URL, and `authorization_token` is a GitHub Personal Access Token with access to the repository.

```json
{
  "type": "github_repository",
  "url": "https://github.com/owner/repo",
  "authorization_token": "<GitHub Personal Access Token>"
}
```

`mount_path` and `checkout` are optional, so your form can leave them blank. Prefilling from the API won't work: `authorization_token` is never echoed in API responses, so you can't retrieve it from the session or its resources after sending it.